In Python code for Claude API tools, a function is paired with a schema that describes it to Claude, and it helps to see at a glance which schema goes with which function. A good way to keep the pairs organized is to reuse the function's name for the schema variable and add an ending to it. The function `get_current_datetime` is thus paired with the variable `get_current_datetime_schema`. In general form, the pattern is `function_name` followed by `function_name_schema`.